Claude Code on web and desktop now supports having a voice conversation with Claude. The feature is in beta. Four plans include it: Pro, Max, Ultra, and Team. Anthropic's Claude changelog names web and desktop as the places in Claude Code where these voice conversations are available.